`expires_in` and `jwt_exp` are the two values of `inference.credentials.exchange.expiry` on a self-hosted Claude Managed Agents server. The setting applies with the `oauth_exchange` supplier and decides where the server reads the lifetime of a model gateway token obtained by exchange. With the default, `expires_in`, the server compares the response's `expires_in` with the token's `exp` claim and uses the earlier one. With `jwt_exp`, it reads only the `exp` claim.

```yaml
inference:
  credentials:
    exchange:
      expiry: jwt_exp
```